The Anthropic Python SDK expresses the migration from extended thinking (manual budget) to adaptive thinking (Claude decides how much to reason) as a few argument changes. The budget disappears, `output_config` appears, and this example also updates the model from Claude Opus 4.6 to Claude Opus 5.6. The `high` effort level is only illustrative.

```python
client = anthropic.Anthropic()

# Before
client.messages.create(
    model="claude-opus-4-6",
    max_tokens=16000,
    thinking={"type": "enabled", "budget_tokens": 10000},
    messages=[{"role": "user", "content": "..."}],
)

# After
client.messages.create(
    model="claude-opus-5-6",
    max_tokens=16000,
    thinking={"type": "adaptive"},
    output_config={"effort": "high"},
    messages=[{"role": "user", "content": "..."}],
)
```